An `IllegalStateException` from `build()` that names two credentials means a Java client for the Claude API was configured with more than one. Anthropic Java SDK v3 disregards `null` and empty `Optional` values, but it rejects any two real settings among `apiKey`, `authToken` and `configurationProvider`. Remove one of them:

```java
AnthropicClient client = AnthropicOkHttpClient.builder()
    .apiKey(apiKey)
    .build();
```

This limit applies to the builders of `AnthropicOkHttpClient`, `AnthropicOkHttpClientAsync` and `AnthropicBackend`.